Claude for Work and the Anthropic API are both commercial products under the classification used by Anthropic's Privacy Center. The Privacy Center names them as examples of the commercial category rather than as a complete list. It sets them apart from consumer products such as Claude Free, Pro and Max, which it addresses in separate guidance.